A recycling company keeps its Kubernetes manifests in Kustomize overlays and applies them by hand. It now wants to drop one of the clusters through which Claude reaches the pickup route planner, and the Helm uninstall command doesn't match how the stack was deployed.

An install of a Claude Enterprise MCP tunnel deployed with `kubectl apply`, including Kustomize, follows the Helm instructions wherever the tool has none of its own. When stopping it, leave out `helm uninstall` and the `&&` before it:

```bash
kubectl -n mcp-tunnel scale deployment/mcp-tunnel --replicas=0
kubectl -n mcp-tunnel wait --for=delete pod --timeout=330s \
  -l app.kubernetes.io/instance=mcp-tunnel,app.kubernetes.io/component=gateway
```

Run these with the departing install's cluster context and name. If the wait times out, look for a stuck pod with `kubectl -n mcp-tunnel get pods` before retrying. Once the pods are gone, finish by deleting the resources in this install's manifests from the cluster.